**Q: A colleague told me Claude can take part in reviewing a Google Doc, with comments and all, instead of only rewriting the text. We pass drafts around a lot, so I'd love to know if that's true.**

Your colleague is right. With Google Docs connected to Claude through the Google Docs listing in the Claude marketplace, Claude can leave comments on a document, and it can respond to suggestions in the document. Commenting even appears in the listing's tagline, "Edit, comment on, and summarize your documents." These review abilities sit alongside the editing ones, such as rewriting or adding sections and fixing formatting. To have Claude comment on a draft, link to that document, because Claude works on documents that you link to.